**A colleague keeps mentioning "the 4Ds" from some Anthropic course. What are they?**

Your colleague means the four core competencies at the center of the AI Fluency Framework, which Claude Academy teaches in its course "AI Fluency: Framework & Foundations." They are Delegation, Description, Discernment, and Diligence, and the nickname "4Ds" reflects the first letter that all four names share. The framework is about AI Fluency, which the course defines as being able to collaborate with AI effectively, efficiently, ethically, and safely. Each of the four competencies is covered in the course, along with key technical and practical concepts.